**Just made my first federation rule in Anthropic and got an ID starting with `fdrl_`. Where am I supposed to put it?**

Set it as the value of the `ANTHROPIC_FEDERATION_RULE_ID` environment variable on the SPIFFE workload that calls the Claude API. A federation rule maps the workload's SPIFFE identity token (its JWT-SVID) to an Anthropic service account, and this variable names the rule to use.

```text
ANTHROPIC_FEDERATION_RULE_ID=fdrl_...
```

Check the prefix, since the setup involves several similar IDs. The issuer's starts with `fdis_`, the service account's with `svac_`, and the workspace's with `wrkspc_`. Only the rule's `fdrl_...` ID belongs in this variable. With file-based authentication in Python, `anthropic.Anthropic()` reads it from the environment along with the other federation variables.